Bash, file operations, web search and the other prebuilt tools reach an agent as a group in Claude Managed Agents (beta), and each can still be adjusted separately. Per-tool adjustments are small objects with a `name` and an `enabled` value, collected under `configs`. The single `tools` entry that holds them, shown here with the Python SDK, is of type `agent_toolset_20260401`.

```python
agent = client.beta.agents.create(
    name="Coding Assistant",
    model="claude-opus-5-6",
    system="You are a helpful coding assistant. Write clean, well-documented code.",
    tools=[{
        "type": "agent_toolset_20260401",
        "configs": [
            {"name": "web_fetch", "enabled": False},
            {"name": "web_search", "enabled": False},
        ],
    }],
)
```